**New to Anthropic's TypeScript SDK and building an internal admin page. How do I read whole lists, and what are the API key and service account resources called?**

Run `for await` over the list call, and the SDK pulls in further pages as the loop proceeds. The Admin API, which manages your Anthropic organization, sits under `client.beta.organization`:

```typescript
for await (const user of client.beta.organization.users.list({ limit: 10 })) {
  // ...
}
```

Multi-word sub-resources are camelCase in TypeScript. API keys are `apiKeys`, rate limits are `rateLimits`, service accounts are `serviceAccounts`, and external keys for customer-managed encryption keys (CMEK) are `externalKeys`. One authentication detail matters for your page: the service account endpoints reject API keys and require an `org:admin` OAuth token.